"Start simple" is one of Anthropic's best practices for skills in Claude. Skills extend Claude with specialized knowledge and workflows, and they require code execution to be enabled. The recommendation is to begin with Anthropic's pre-built skills in order to understand how skills work, and to create custom skills after that. The built-in set includes skills for Excel spreadsheets, Word documents, PowerPoint presentations and PDFs, and Claude uses them automatically when they are relevant to a request.